A template in a case-building script drops the units from expected answers, and a reviewer of the resulting Claude API eval spots one such row. Correcting that row by hand leaves every other row the template touched just as broken. The repair that reaches all of them is to change the script and produce the set again. Claude Platform's eval health checklist applies this to any cases that come from a pipeline and names the rule "fix the generator, not the filter."